Sam, a release engineer, must permit two plugin catalogs in Claude Code: one in a GitHub repository on its `main` branch, and one on the company's GitLab server on a `production` branch.

Both fit the managed-only allowlist `strictKnownMarketplaces`. A `github` entry requires `repo`, and a `git` entry requires `url`. Each also accepts `ref`, which is a branch, tag, or commit SHA, and `path`, the marketplace file's path in the repository.

```json
{
  "strictKnownMarketplaces": [
    { "source": "github", "repo": "acme-corp/plugins", "ref": "main", "path": ".claude-plugin/marketplace.json" },
    { "source": "git", "url": "https://gitlab.example.com/tools/plugins.git", "ref": "production" }
  ]
}
```

Matching for these entries is exact and includes the optional fields. A user's source needs the same `repo` or `url`, and its `ref` must equal the entry's or be undefined on both sides.